The Code of Conduct of the GitHub repository anthropics/claude-code-playground gives five examples of unacceptable behavior. The first is sexualized language or imagery, along with sexual attention or advances of any kind. The second covers trolling, insulting or derogatory comments, and personal or political attacks. Public or private harassment is the third. The fourth is publishing others' private information, such as a physical or email address, without their explicit permission. The last is other conduct that could reasonably be considered inappropriate in a professional setting.